**Choosing required fields for a parser**

A telecom's platform team is writing typed models for data about claude.ai uploads, and needs to decide which parts of a file's Microsoft classification record are guaranteed.

The Compliance API returns Microsoft Purview sensitivity labels (beta, Claude Enterprise organizations) in a `purview_sensitivity_labels` object, which holds a `type` and a `labels` array:

```json
{
  "purview_sensitivity_labels": {
    "type": "found",
    "labels": [
      {
        "label_id": "1e5447a7-0548-4856-b1af-4c253c3ad016",
        "entra_tenant_id": "f44a5b26-9898-45b5-9cf1-e62a1a758d3c",
        "set_at": "2026-09-30T14:02:11Z",
        "has_protection": false
      }
    ]
  }
}
```

Every entry in `labels` has `label_id`, the label's GUID, so that field can be required. Make `entra_tenant_id`, `set_at`, `has_protection`, and any other entry field optional and nullable, since each can be `null` or absent. The whole `purview_sensitivity_labels` field can also be missing or `null`. Group and join records on `label_id`, as it is the one value each entry carries.